# Postmortem: 400 errors after a shared helper gained `inference_geo`

**Setting.** A Python service on Claude Platform on AWS sent all of its Messages API calls through one helper. Summaries used Claude Opus 5.6, and short labels used Claude Haiku 4.5.

**Change.** A developer added the `inference_geo` parameter, which chooses the geography where inference runs, to the helper:

```python
from anthropic import AnthropicAWS

client = AnthropicAWS()

def ask(model, text):
    return client.messages.create(
        model=model,
        max_tokens=1024,
        inference_geo="us",
        messages=[{"role": "user", "content": text}],
    )

ask("claude-opus-5-6", "Hello!")   # accepted
ask("claude-haiku-4-5", "Hello!")  # 400 error
```

**Impact.** Summary calls succeeded and ran in US data centers. Every label call failed.

**Cause.** Support for `inference_geo` begins with Claude 4.6. A request that carries the parameter to an earlier model, such as Claude Haiku 4.5, is answered with a 400 error.

**Resolution.** The team moved labeling to `claude-haiku-5-5`, a model later than Claude 4.6, and kept the argument. Leaving the argument off the Claude Haiku 4.5 calls would also have removed the cause of the error.

**Follow-up.** The review noted that geography does not have to be repeated in every call. Claude Platform on AWS also offers two workspace-level controls, `allowed_inference_geos` and `default_inference_geo`. Once a workspace has a `default_inference_geo`, requests that omit `inference_geo` take that value. Without such a default they go to `global`.